Missing SharedRuntime support is the reason an iPad user cannot run Claude inside Excel on iPad. SharedRuntime is a requirement of the add-in, and iPad does not offer it. For that reason Excel on iPad is an unsupported version of Claude for Excel, alongside Excel on Android and Excel 2016 and 2019 with a perpetual or volume license.